**Internal service catalog entry: Claude advisor tool**

**Summary.** Lets a faster, lower-cost executor model consult a higher-intelligence advisor model for strategic guidance while it generates.

**Maturity.** Beta. Requests must include the beta header `advisor-tool-2026-03-01`. In the Messages API, the entry in `tools` has type `advisor_20260301` and name `advisor`. The header and the type carry the same date in different formats, so copy each string exactly.

**Platforms.**

| Platform | Status |
| --- | --- |
| Claude API | beta |
| Claude Platform on AWS | beta |
| Claude Models on Google Cloud (Anthropic managed) | beta |

**Models.** Support spans five families:

- Fable: `claude-fable-5-2`, `claude-fable-5-1`, `claude-fable-5`
- Mythos: `claude-mythos-5-2`, `claude-mythos-5-1`, `claude-mythos-5`, `claude-mythos-preview`
- Opus: `claude-opus-5-6`, `claude-opus-5-5`, `claude-opus-5`, `claude-opus-4-8`, `claude-opus-4-7`, `claude-opus-4-6`
- Sonnet: `claude-sonnet-5-6`, `claude-sonnet-5-5`, `claude-sonnet-5`, `claude-sonnet-4-6`
- Haiku: `claude-haiku-5-5`, `claude-haiku-4-5-20251001`

Two models appearing on this list does not mean that they can be combined. The executor and the advisor have to form a valid pair.

**Data handling.** The advisor model's output comes back in the API response, and once that response is delivered nothing is kept server-side. The tool is eligible for zero data retention (ZDR), with restrictions that apply to Covered Models.